**How long do transcripts stick around in an EFS bucket? Can I raise it to 90 days?**

Ninety is out of range. In the Enterprise Frontier Safeguards (EFS) CloudFormation template, `TranscriptsExpiryDays` sets the number of days after which a transcript expires. It takes a whole number from 1 to 28 and defaults to 28, which you should keep unless Anthropic gives you another number.

Review summaries follow the same period, or `ReviewExpiryDays` (the review file setting) when that is shorter. An expired transcript or summary becomes a noncurrent S3 version, and that version expires 3 days later. Removal can lag, since S3 rounds each step up to the next midnight UTC and clears expired objects in the background.